"Do I have to go register somewhere first?" asks a freelance developer who wants to try AI usability testing on a client's prototype this afternoon. He has never used TheySaid and expects the usual detour: a sign-up form, then creating a workspace, then coming back to connect everything. The TheySaid plugin for Claude skips that separate step, because no existing TheySaid account is needed. Its OAuth flow, the authorization step that connects the plugin to TheySaid, handles sign-up and workspace creation inline. He adds the plugin from the Claude marketplace, goes through the OAuth flow, and his account and workspace are created during that same process.